**Clutch.co in the Claude Marketplace**

Clutch.co has a listing in the Claude marketplace, at claude.com/marketplace/plugins/clutch, that brings B2B service-provider discovery into Claude. B2B stands for business-to-business, and a service provider in this setting is a company, such as an agency or a consultancy, that does work for another company. The listing states its purpose in one line: "Find agencies, get quotes, and hire a trusted company for your next project." An "Add to Claude" link appears beneath that line.

In its description, Clutch says that it helps users with three activities: finding agencies and consultants, comparing them, and hiring the right ones. The fields it names are marketing, development, design and IT services, and the list ends with "and more," so these four are examples and do not mark the limit of coverage.

The scale of the data is given in three figures, all of them claims made in Clutch's listing. The first is the number of companies, stated as 430,000+ vetted companies. The second is geographic reach, stated as 150+ countries. The third is the volume of feedback, stated as 300K+ verified client reviews. Each figure carries a plus sign, which makes it a lower bound. The listing applies the word "vetted" to the companies and the word "verified" to the reviews, and it does not explain how either check is carried out.